A law clerk helping a colleague set up Claude has answered only the first few questions and is curious what gets recorded at this stage, and where. In the litigation-legal plugin (GitHub repository anthropics/claude-for-legal), the `/cold-start-interview` skill builds a practice profile in the plugin config at `~/.claude/plugins/config/claude-for-legal/litigation-legal/CLAUDE.md`. It tells Claude to write three headed blocks into that config immediately after the opening of the interview:

```
## Role
## Who's using this
## Available integrations
```

The skill also tells Claude to add `## Outputs`, containing the work-product header rule per the CLAUDE.md template. The role entry matters early because the plugin's other skills read it to pick their defaults and vocabulary. The integrations table can later be refreshed with the `--check-integrations` flag, without repeating the full interview.